# How to show a Managed Agents reply while it is being written

Claude Managed Agents (beta header `managed-agents-2026-04-01`) delivers session activity as server-sent events on `GET /v1/sessions/{session_id}/events/stream`. An agent reply arrives there as one finished `agent.message`, called the buffered event. To display text before that event exists, request previews.

**1. Opt in on the connection.** Add the `event_deltas[]` query parameter. Without it, the connection receives no `event_start` or `event_delta` events. Previews are also never part of the session's event history.

```bash
curl -g "https://api.anthropic.com/v1/sessions/$SESSION_ID/events/stream?event_deltas[]=agent.message" \
    -H 'anthropic-version: 2026-10-21' \
    -H 'anthropic-beta: managed-agents-2026-04-01' \
    -H "Authorization: Bearer $ANTHROPIC_API_KEY"
```

**2. Open a draft on `event_start`.** Its `event` field holds two things only: the type and the id of the event being previewed. Store the draft under `event.id`. Zero or more `event_delta` events for that id come next.

**3. Merge each `event_delta`.** Find the draft through `event_id`, which equals the `event.id` from step 2. The `delta` object has `type: "content_delta"`, a `content` text block and an optional numeric `index`. The block is a partial element of the message's content array, shaped like the elements of the buffered message. If you have not seen the index before, insert the block as that entry. Otherwise append it to the entry already there.

**4. Replace the draft with the real event.** The preview normally ends when the buffered `agent.message` with the same `id` arrives. Deltas are best-effort and can stop early, so the draft may be incomplete. The buffered event carries the complete content, and that version is the one to keep.

**5. Handle the exception.** After an error or interrupt mid-stream, no buffered event comes, and `span.model_request_end` closes the preview.